**The fallback model rejects one of my settings. Can I still redeem the Claude credit token?**

*My refused request has a `thinking` value that the fallback model won't accept. Can I swap in one it likes?*

Substituting a value isn't allowed, though removal sometimes is. In the Claude API's fallback credit beta, where a retry redeems a refusal's token, it depends on which beta the refused request sent.

A token from a request with `server-side-fallback-2026-07-01` lets the retry omit `thinking`, `output_config.effort` or `output_config.task_budget` when the fallback model rejects that value. Delete the field entirely.

Any other token gives no such option. If the fallback model rejects a setting other than effort or speed, no valid retry exists for that token, and you should retry without it.